# How to Port a `@function_tool` to the Claude Agent SDK (Python)

In the OpenAI Agents SDK, `@function_tool` builds a tool's schema from type hints and the docstring. The Claude Agent SDK replaces it with two pieces, `@tool` and `create_sdk_mcp_server`. The function's logic stays as it was, and only the wrapper changes.

1. **Write the metadata out.** Pass the name, description and schema to `@tool` as explicit arguments. What you write there is what the model sees.
2. **Change the signature.** Make the handler `async` and give it a single `args` dict in place of named parameters.
3. **Wrap the return value** as `{"content": [{"type": "text", "text": ...}]}`.
4. **Bundle the tool** into a server.

```python
import json
from claude_agent_sdk import create_sdk_mcp_server, tool

@tool(
    "check_policy",
    "Look up the expense policy for a category. Returns the approval limit. Valid categories: meals, travel, software, other.",
    {"category": str, "amount": float},
)
async def check_policy_claude(args):
    limits = {"meals": 75.0, "travel": 500.0, "software": 200.0, "other": 50.0}
    category, amount = args["category"], args["amount"]
    result = {
        "category": category,
        "limit": limits.get(category.lower(), 50.0),
        "requires_receipt": amount > 25.0,
    }
    return {"content": [{"type": "text", "text": json.dumps(result)}]}

policy_server = create_sdk_mcp_server(name="expense", tools=[check_policy_claude])
```

The last line creates an MCP server that lives inside your Python process. The word "server" suggests more than is there: no subprocess starts and no network transport is involved. Where the OpenAI Agents SDK takes the decorated function directly in `tools=[...]`, the Claude agent receives `policy_server`, because the server is the unit you pass to it.